**First time building anything like this. My Inference hooks endpoint has to sit on the public internet, so what's this "signing secret" for, and do I need to write code for it?**

You do. Inference hooks, a Claude Enterprise feature, send signed requests to your AI security server, the endpoint that returns allow or deny verdicts. Verifying those signatures on incoming requests is part of building the server.

The secret is managed under **Request signing**. The button reads **Generate secret** when your organization has none and **Rotate secret** afterward. Rotation is an immediate cutover: the new secret is revealed once, the old one can't be retrieved, and no request is signed with both. Requests signed with the previous secret can still arrive briefly after a rotation, so your verification has to handle that switchover.